**When I start a Claude Code session with `--environment`, how do I choose which branch it checks out?**

Add `--ref <branch>`. Used together with `--environment`, it bases the new session's checkout on the ref you name. This command bases the checkout on `main` in the environment `ccpool_abc123`:

```bash
claude -p "Run the smoke test" --environment ccpool_abc123 --ref main
```

The `--ref` flag requires Claude Code v2.1.224 or later. If your installation is older than that, run `claude update` to move to the latest version first.